Tomás administers a vault of secrets for a small agency. His Go cleanup tool needs two buttons, one that removes an entry and one that files it away, and he had planned a single function with a boolean flag and one return type.

The Anthropic Go SDK treats these as separate beta operations on vault credentials. `client.Beta.Vaults.Credentials.Delete` sends DELETE `/v1/vaults/{vault_id}/credentials/{credential_id}` and returns `*anthropic.BetaManagedAgentsDeletedCredential`. `client.Beta.Vaults.Credentials.Archive` sends POST `/v1/vaults/{vault_id}/credentials/{credential_id}/archive` and returns `*anthropic.BetaManagedAgentsCredential`.

```go
// deleteParams is an anthropic.BetaVaultCredentialDeleteParams
deleted, err := client.Beta.Vaults.Credentials.Delete(ctx, credentialID, deleteParams)

// archiveParams is an anthropic.BetaVaultCredentialArchiveParams
archived, err := client.Beta.Vaults.Credentials.Archive(ctx, credentialID, archiveParams)
```

The tool would make one call or the other for a given entry. Their results differ in type, so Tomás writes a handler for each button.